**Q: Who picks an MCP tunnel's hostname, and can it be reused after the tunnel is archived?**

Anthropic picks it. In the Anthropic Terraform provider, the `anthropic_beta_tunnel` resource, which manages a tunnel that lets Anthropic reach MCP servers inside a private network, exposes the hostname as the read-only `domain` attribute, so you cannot set it in configuration. The value is globally unique and is never reused, even after the tunnel is archived. MCP server URLs whose host is a subdomain of `domain` are routed through the tunnel, so a replacement tunnel, which gets a new `domain`, handles a different set of hosts.